A trucking dispatcher's nephew is building her a Go helper that lists weather warnings by US state. Two things bother him: people type "ny" in lowercase, and some warnings arrive with blank fields that print as empty lines.

Both are handled by the `get_alerts` tool in the Model Context Protocol (MCP) weather server tutorial for the Go SDK. The tool uppercases the two-letter state code with `strings.ToUpper(input.State)` and then requests `https://api.weather.gov/alerts/active/area/{state}` from the National Weather Service. For each alert it prints five items: event, area, severity, description and instructions. Go's `cmp.Or` fills in fallback text wherever a field is empty:

```go
props := alert.Properties
event := cmp.Or(props.Event, "Unknown")
areaDesc := cmp.Or(props.AreaDesc, "Unknown")
severity := cmp.Or(props.Severity, "Unknown")
description := cmp.Or(props.Description, "No description available")
instruction := cmp.Or(props.Instruction, "No specific instructions provided")
```

The formatted alerts are then joined with `\n---\n` into one text result.